**"Split reading from acting"**

"Split reading from acting" is a Claude Managed Agents (beta) design for work that involves untrusted input, which is text someone outside your team can write. It places three agents in a single multiagent session. The lead agent assigns the tasks. The fetcher reads the web, and the writer changes files or records. All three still share the session's sandbox, its files and the vault credentials, so the design separates only their tools and conversations. The lead can also pass text from the fetcher's results on to the writer.